**Rubric for a deployment outcome in Anthropic's Terraform provider: inline or a file?**

It can be either. In the `anthropic_beta_deployment` data source, `initial_events.user_define_outcome.rubric` describes how to grade the outcome that the agent was asked to produce, and it is text or a file reference. The nested schema has two read-only attributes for the two forms. With a file reference, `rubric.file.file_id` is a string holding the ID of the rubric file. With text, `rubric.text.content` is a string holding the rubric content itself. The rubric belongs to `user_define_outcome`, which appears in the `initial_events` list of events sent to each session immediately after it is created.